**When `retry: true` is ignored**

`retry: true`, returned inside `hookSpecificOutput` by a Claude Code `PermissionDenied` hook, normally tells the model it may retry a denied tool call. Claude Code disregards it when the auto mode classifier produced no verdict on the action. That happens when the classifier's response didn't parse, or when a safety check separate from auto mode refused the classifier's own request. In those cases the rejection message already tells the model whether to retry later or move on.